Tidying up a farm-sensor alert service on AKS, a developer sees two values both called a client ID in the code that fetches a Microsoft Entra token for the Claude API. He plans to collapse them into one variable.

They belong to different objects in Entra Workload Identity, and one must never stand in for the other. `<APP_ID>` is the client ID of the app registration that represents the Claude API audience. It appears in the scope, asking Entra for a token addressed to that audience. `AZURE_CLIENT_ID`, injected into the pod by the `azure-workload-identity` webhook, is the managed identity's client ID and says who is calling. In the Python form data sent to Entra's token endpoint:

```python
"client_id": os.environ["AZURE_CLIENT_ID"],
"scope": "api://<APP_ID>/.default",
```

A decoded v2.0 token shows the split: `aud` holds `<APP_ID>`, and `azp` holds the value of `AZURE_CLIENT_ID`.